**Incident review (illustrative): a dependency upgrade turned refused deletes into full deletes**

*Setting.* A team manages custom Agent Skills (uploaded folders of instructions and scripts for Claude) on Claude Models on Google Cloud (Anthropic managed). A nightly Python script deleted old Skills through `client.beta.skills`.

*What happened.* While the script sent the `skills-2025-10-02` beta header, the Skills API answered a delete with a 400 error whenever the Skill still had a version. The script treated that error as "skip this one". The team then upgraded to Python SDK 1.2.0, where `client.beta.skills` no longer sends the header. From that night, each `DELETE /v1/skills/{skill_id}` removed the Skill and every version in one call. Switching to `client.skills` would have behaved the same way.

*Cause.* Leaving the beta has four steps: remove the header, rename the changed fields, store version IDs in place of epoch-microsecond versions, and review delete calls. The upgrade performed the first step implicitly, and nobody performed the fourth.

*Investigation.* The team had turned on Data Access logs in Cloud Audit Logs, which is how Skills API requests are audited on this platform. One missing Skill could not be traced there. A colleague recalled removing it in the Claude Console, and Data Access logs can miss Console actions. The Compliance API's Activity Feed covers those actions, but the organization had the Compliance API off, and operations from such a period are not recorded and cannot be recovered.

*Actions.*
1. Add the team's own check before any delete, since the API's refusal is gone.
2. Turn on the Compliance API, so the Activity Feed logs creation and deletion of Skills and Skill versions from the Console, a CLI sign-in or a Developer API key.
3. Finish the field renames and version ID changes.